**The name and picture on Claude's GitLab comments**

When Claude Tag comments or works on an issue in GitLab, teammates see the display name and avatar of the account created for Claude, so an admin sets both to whatever the team should see. That account, with an address such as `claude@yourcompany.example.com`, can be a regular user handled as a bot seat. Organizations on GitLab Premium or Ultimate have a better fit available, one that is plainly not a person: a service account.